Birdwatchers using a species identification app keep getting answers drawn from random forums, and the developer wants Claude to consult only a few ornithology sites. She is considering writing her own filter to discard unwanted links after each search.

Claude Platform handles this with web domain restrictions on the `web_search` and `web_fetch` tools. An `allowed_domains` list names the only hosts a tool can reach, and a `blocked_domains` list names hosts it can never reach.

Two APIs support the feature, at different stages. In the Messages API its status is Available. In Managed Agents it is in Beta and requires the `managed-agents-2026-04-01` beta header. For the Messages API, she sets the list on the tool in the request. For Managed Agents, she sets it on the `web_search` and `web_fetch` entries of the agent toolset, where each list holds at most 64 ASCII domains and `web_fetch` domains cannot include a path.